Prompt caching is the right fit on Claude Platform when an agent's list of tools is large but fixed. Tool definitions that stay stable can be cached once, and the cached prefix can then be reused across thousands of requests. The benefit is a lower token cost for those repeated definitions on the requests that follow.